**Q: Which writes does the TRES invoice/bill matching skill make, and in what order?**

The `tres-invoice-bill-matching` skill in the TRES Finance plugin for Claude Code runs up to three TRES mutations in a fixed order after the user confirms the summary, and Claude is told to report the result of each. First comes `matchApAr`, which always runs and links the ledger sub-transaction to the ERP invoice or bill. Second is `setManualFiatValue`, which runs only if the user opted in to fiat alignment, meaning the transaction's fiat value is set to the invoice or bill amount. Third is `syncSpecificTransactions`, which pushes the transaction to the connected ERP and runs only after Claude asks the user and gets an explicit yes.